# Worked example: reading an over-limit `SDKContextUsage` (TypeScript Agent SDK)

`SDKContextUsage`, exported by the TypeScript Agent SDK since v0.3.232, is the structured version of Claude Code's `/context` report. Suppose that a report contains these illustrative values (other fields omitted):

```typescript
const report = {
  total_tokens: 212000,
  raw_max_tokens: 200000,
  percentage: 106,
  over_limit: { tokens_over: 12000, kind: "compaction_window" },
};
```

**Step 1: identify the window.** Claude Code measures usage against `raw_max_tokens`. That number is either the model's context window or, when one applies, a lower auto-compact window. The lower window might be one that you configured, or the 200K boundary that Claude Code applies to some models with a 1M-token window. A value of 200000 therefore does not prove that the model itself stops there.

**Step 2: read the usage.** The 212000 in `total_tokens` is an estimate of the tokens in use. Claude Code does not clamp it to the window, which is how it can be larger than `raw_max_tokens`.

**Step 3: check the ratio.** Dividing 212000 by 200000 gives 106 percent. `percentage` is that ratio rounded, and values above 100 are valid for a session over the limit.

**Step 4: interpret `over_limit`.** The object exists only because `total_tokens` exceeds `raw_max_tokens`. Its `tokens_over` is the excess, 12000. Its `kind` tells you how Claude Code resolved the window, and it does not predict whether the API will accept the next request. In this report, `compaction_window` marks a compaction-policy window, which may or may not match the model's limit. A value of `hard_limit` would instead have meant that Claude Code believes the window is the model's own limit, beyond which the API refuses requests.